**`configs` and the zoom switch**

`configs` is the object in a `computer_toolset_20260801` entry that adjusts individual member tools of Claude's computer use toolset, including `zoom`. The toolset enables zoom by default, which reverses the earlier tool, where `enable_zoom` defaults to `false`. An environment with no zoom implementation keeps the previous behavior with this entry:

```json
{
  "type": "computer_toolset_20260801",
  "configs": {
    "zoom": { "enabled": false }
  }
}
```

The alternative is to implement zoom and leave `configs` out entirely, which accepts the default and lets Claude zoom.